**Handling work when the environment is self-hosted**

A developer who self-hosts a Claude Managed Agents (beta) environment needs more than the calls that create, update or archive the environment itself. There is also the environment's work to deal with, and the Python and TypeScript SDKs group a poller, a stats call and a stop call for that purpose. All three sit in a nested namespace called `environments.work`, under `client.beta`.

```
client.beta.environments.work.poller / stats / stop
```